**`client.Beta.Skills.Delete()` in the Anthropic C# SDK**

`client.Beta.Skills.Delete()` is the delete method of the beta Skills service in the Anthropic C# SDK. Version 12.44.0 (2026-08-27) changed it to remove a Skill together with every one of its versions. Before that release, the call was refused as long as any version of the Skill existed. The return type changed in the same release:

```text
before 12.44.0: SkillDeleteResponse
from 12.44.0:   BetaDeletedSkill
```

Code that counted on the refusal to protect a Skill with versions no longer has that protection after upgrading.